Elena builds tools for an architecture office. Colleagues want Claude to operate a drawing program on their computers and to read and write project folders on their drives. Few of them have Node or Python installed.

In the decision matrix of the `build-mcp-server` skill, from Anthropic's `mcp-server-dev` plugin, both jobs call for MCPB. That is a local Model Context Protocol (MCP) server packaged with its runtime, so users don't need Node or Python, and the skill calls it the sanctioned way to ship local servers.

The tool pattern differs by row. Driving a local desktop app uses one tool per action. For reading or writing the local filesystem, the matrix says "Depends on surface", meaning the number of actions exposed. Elena would count hers: under about 15 suggests one tool each, and dozens to hundreds suggests search + execute.